Replacing the OAuth client ID that Anthropic holds for a published Claude directory listing isn't immediate, since the new ID waits for a reviewer. People who connected before the change signed in with the previous client, so the developer should keep it functioning on the authorization server. The change starts on the listing's submission detail page in the developer portal (claude.ai/directory/manage). Its **Connection & authentication** section shows either **Edit authentication** or **Author authentication**, and the one shown is the one to click.